**Rapid mod toasts on Claude Code versions before v2.1.290**

Two seconds was once the gap that a Claude Code mod needed between toasts. On versions earlier than v2.1.290, a `$.ui.toast` call made within that time of the last toast shown for the mod had its toast discarded. Anyone chasing a missing toast on such a release can start the session with `claude --debug` and search the debug log for `within 2000ms of the last; dropped`.